A hand-edited wiki page of links is how a meal-kit company tracks its Claude experiments: one for substitution suggestions, one for delivery-issue replies, one for weekly menu blurbs. All three are being tuned at the same time, and the links keep going stale.

Each of these is a flow, a directory under `.claude/hillclimb/` created by the claude-api skill's hill-climbing workflow (`/claude-api hillclimb`), with its own `report.html`. When several flows run in parallel, the full viewer can generate the landing page:

```
build-report.mjs --index .claude/hillclimb/
```

The argument is the parent directory, and the output is an `index.html` linking to every child flow's report. The script lives at `shared/evals/report/build-report.mjs` relative to the skill's base directory and runs with `node` or `bun`. `--index` is a full-viewer feature, so the team needs `build-report.mjs` on disk, and the lite builder isn't a substitute.